**Briefing: finding and identifying Kling 3 Pro in QuickDesign**

**What it is.** The QuickDesign skill in the anthropics/claude-plugins-community repository documents video models for the `@quickdesign/cli` tool. One of its model pages covers Kling 3 Pro and describes it as a cinematic motion model.

**How it is listed.** The slug, which is the identifier used in commands, is `kling-3-pro`. The category is `video_generate`, the provider is `fal`, and the status is "budget".

**Where current details come from.** The skill gives two commands for live facts. The first returns the cost at a given duration, five seconds in this case. The second pulls the entry for this model out of the list of video models.

```bash
quickdesign cost kling-3-pro -d 5
quickdesign video models | jq '.data[] | select(.slug=="kling-3-pro")'
```

The duration argument matters because Kling 3 Pro runs from 3 to 15 seconds and is priced by `duration_lookup`, with a separate cost for each length. The skill says to look the cost up before submitting.

**Which generation to pick.** Three earlier Kling versions remain available: `kling-2.6-pro`, `kling-2.1-pro` and `kling-2.1-standard`. They are kept for users who have prior workflows. For anything new, the skill says to default to the `kling-3-*` models.

**How to compare the family.** One command filters the video costs down to the Kling models:

```bash
quickdesign cost --category video | grep kling
```